A backend developer at a small travel company wants Claude to open web pages and click through them, and she would like to read the smallest working example before she designs anything of her own. The Browser Toolset Quickstart, in the `browser-toolset` folder of the anthropics/claude-quickstarts GitHub repository, fits that need. It is the minimal Chrome DevTools Protocol (CDP) example of Claude's browser toolset, `browser_toolset_20260801`, and it comes in both Python and TypeScript.

Its example driver, the code that carries out the model's browser calls, is a few hundred lines long. It controls one Chromium tab over raw CDP and implements five of the toolset's tools. She can read it to learn the interface, but the quickstart's README states that the driver is not production code.